**Should I schedule our bulk token-counting job overnight so it doesn't starve live chat traffic?**

*Both would run against the Claude API, and I don't want customers hitting rate limits.*

Rate limits give you no reason to. Token counting and message creation on the Claude API have separate, independent limits, so the bulk job can't use up the allowance that your chat needs for creating messages. It works in the other direction too: a busy hour of chat leaves your counting allowance untouched. What the job does have to respect is the counting endpoint's own requests-per-minute cap, which is set by usage tier: 5,000 on Start, 10,000 on Build and 20,000 on Scale. Pace it against that number alone.